**After widening a federation rule to a second workspace**

*We just extended our Workload Identity Federation rule to a second workspace, the one with Enterprise Frontier Safeguards (EFS). Nothing to change in the service, right?*

One change is needed. When a federation rule covers more than one workspace, set `workspace_id` in the federation token exchange to choose the workspace for Messages API requests. A credential for more than one workspace makes that choice with the `anthropic-workspace-id` header. A Developer API key for one workspace is the simple case, since the key's scope sets its workspace.

Make the choice explicit before sending customer traffic. Each request goes through the workspace its credential acts on, and going through the wrong one can succeed without EFS.